**Design note: why admin work gets its own `ant` profile**

In the `ant` CLI for the Claude API, OAuth scopes (the permissions on a token) belong to a profile, a stored login. Every token that a profile mints carries that profile's full scope set. If the profile used for daily inference held `org:admin`, each routine request would present a token able to reach organization-administration endpoints.

The recommended layout therefore has two profiles. One, such as `admin`, holds the privileged scope. The other, such as `default`, stays unprivileged and handles day-to-day calls to Claude. You pick between them with the `--profile` flag or the `ANTHROPIC_PROFILE` variable:

```sh
ant --profile default models list
ANTHROPIC_PROFILE=default ant models list
ant auth status    # what the active token carries
```

The defaults support this split. An ordinary `ant auth login` requests no privileged scopes, so `org:admin` must be asked for explicitly, and the server issues it only to users whose role includes it.

Two behaviours can undermine the separation. A login that names a profile also activates it, which leaves `admin` active after a privileged login. Record the profile marked `*` in `ant profile list` first, then restore it with `ant profile activate <profile>`. Use another listed profile if none was marked or `admin` was.

The second risk is a proxy or gateway configured in `ANTHROPIC_BASE_URL`, which would receive the privileged token. Strip the variable from each command on that profile, and reset the stored URL after login, since an existing profile holds on to the base URL of its first login:

```sh
ant profile set base_url https://api.anthropic.com --profile admin
env -u ANTHROPIC_BASE_URL ant --profile admin models list
```